`"disabled"` and `"between_tools"` are two values of `thinking.type` that some Claude models accept, and neither works with the beta `"drop_block"` value of `thinking.block_binding.prefix_mismatch_behavior`. This matters when a Claude API computer use application prunes (removes) older screenshots on a model with preserved thinking, because later thinking blocks become invalid. Under either type, the application edits the history itself: it finds the earliest pruned screenshot and removes each `thinking` block and each `redacted_thinking` block positioned after it.